At an architecture firm, a rules engine checks staff requests to Claude and writes its own block messages. Some run past 800 characters, and its ticket IDs contain spaces. The developer fears that one sloppy field could void a block and let the request through.

Under Inference hooks, available only to Claude Enterprise organizations, the engine acts as an AI security server returning JSON verdicts, and a deny is never discarded over a formatting problem. A `deny_reason` over 500 characters is truncated. A malformed `reference_id`, one that breaks the limit of 50 characters from `[A-Za-z0-9._:/-]`, is silently dropped. In both cases the `action` is still honored.

Fixing the ticket IDs remains worthwhile, because a dropped ID is lost without warning. The leniency also has a boundary: the response must still be HTTP 200 with a parseable verdict whose `action` is `allow` or `deny`.